Working from a chat message, Pieter typed the catalog's friendly name, `engineering-tools`, into the URL of his request to change its install default. A reviewer flagged it before he ran it.

The Update Plugin Marketplace endpoint of the Claude Enterprise Plugins API identifies the marketplace by ID rather than by name. In `POST /v1/organizations/plugin_marketplaces/{marketplace_id}`, the path parameter `marketplace_id` is a string holding the plugin marketplace's ID, and such IDs begin with the prefix `marketplace_`. The name is a separate field on the marketplace object. A correct URL looks like this:

```
https://api.anthropic.com/v1/organizations/plugin_marketplaces/marketplace_01HxQ3v9KpZ2mTn8RwLc4Ys7
```

Pieter can add a guard to his script that checks the value starts with `marketplace_` before sending. The ID must refer to one of the organization's own marketplaces, since a member's personal marketplace returns 403.